**Q: I'm new to administering Claude. We use customer-managed encryption keys and keep Chat and Cowork unified switched off. Can I go straight to enabling local compute for Claude Science, or is there something to do beforehand?**

There is a step beforehand. An organization with customer-managed encryption keys (CMEK) that keeps **Chat and Cowork unified** off has to set up Claude Science in Cowork first. The same applies to a CMEK organization that has zero data retention for Claude Code. Either condition is enough to require it.

Once that's done, an Owner can let members run Claude Science code on their own computers and over SSH, unless the key covers only some workspaces. Start by turning on **Members' computers** in **Organization settings > Claude Science**.